**The `command` lines of `mcp-proxy` and `tunnel-client`**

`mcp-proxy` and `tunnel-client` are the long-running services in a Claude Enterprise MCP tunnel deployed with Docker Compose. The proxy starts with a `-config` flag and a `-tunnel-domain` flag, each written with one dash. The client starts with `connect` and a two-dash `--config` flag, and it also receives `TUNNEL_ID` as an environment variable. Each service has `restart: unless-stopped`.

```yaml
  mcp-proxy:
    command: ["-config=/etc/mcp-gateway/config.yaml", "-tunnel-domain=${TUNNEL_DOMAIN:?}"]
    restart: unless-stopped

  tunnel-client:
    command: ["connect", "--config=/etc/tunnel-client/config.yaml"]
    environment:
      TUNNEL_ID: ${TUNNEL_ID:?}
    restart: unless-stopped
```